In the reply to a workspace rate limit update, `limits` holds the overrides that remain on the group after the change. Cleared limiter types are not listed, and the array is empty once no override is left. Setting `requests_per_minute` to 2000 and clearing `input_tokens_per_minute` on the Claude Opus 5.5 group, where those were the only overrides, yields this `limits` value:

```json
[
  {
    "type": "requests_per_minute",
    "value": 2000,
    "org_limit": 4000,
    "source": { "type": "workspace" }
  }
]
```

The update belongs to Claude's Rate Limits API (Admin API) and is unavailable on Claude Platform on AWS.